An orchestra's web developer maintains a tool that drafts concert program notes. She needs the workspace ID for a new environment, and she also hoped to script the organization's administration. She holds `roles/claude.user` and can't get into any settings screen.

The orchestra runs on Claude Models on Google Cloud (Anthropic managed), the Claude API operated by Anthropic and reached through a Google Cloud project. Its Claude Console is entered from the Google Cloud console. Among the predefined roles, `roles/claude.admin` alone can open it; `roles/claude.user` and `roles/claude.viewer` cannot. The workspace ID starts with `wrkspc_` and appears in the Console under Settings > Workspaces, so she has to ask a colleague with Console access.

Her scripting plan faces a limit: most of the Admin API isn't offered on this platform. For tasks that both the Console and the API or `ant` CLI can do, the API or `ant` is the recommended route.